Anja, the only operations person at a nonprofit, needs to take one old automation out of one workspace today and has no wish to write a program for it. A single terminal command will do.

The Claude API's Delete Service Account Workspace Member endpoint removes a service account from a workspace and can be called with curl:

```bash
curl https://api.anthropic.com/v1/organizations/workspaces/$WORKSPACE_ID/service_accounts/$SERVICE_ACCOUNT_ID \
    -X DELETE \
    -H 'anthropic-version: 2026-10-21' \
    -H "Authorization: Bearer $ANTHROPIC_API_KEY"
```

Despite its name, `$ANTHROPIC_API_KEY` must hold an OAuth access token with the `org:admin` scope, from `ant auth login --scope org:admin` or a workload identity federation rule. An Admin API key is not accepted. Anja sets the two ID variables and runs it, knowing that archived workspaces return 400 and the implicit default-workspace membership persists despite a 200.